**Who can do what: a role guide to smart reports, surveys, and budgets in Claude Enterprise**

Claude Enterprise attaches different actions to different roles across three features: smart reports (analyses of a team's work in Claude and its cost), in-app surveys (short feedback cards shown to members), and pooled group budgets (one shared monthly budget per group). Find the goal, then the role it needs.

**A team lead should see findings for their own group, but is not an admin.** An owner can allow this. Owners may let non-admin team leads run smart reports for their own groups, which puts the findings with the people closest to the work.

**The same question about model usage or cost keeps coming up.** Smart reports answer custom questions on both topics. An admin can save questions and custom insights as templates for reuse in later reports.

**A report shows that a spend limit is holding someone back.** This calls for an admin with billing permission, who can raise the limit from the report itself.

**A survey needs different questions or a narrower audience.** Admins customize or remove questions, and they choose who gets the survey, when it runs, and where it appears. On the member's side it shows up as a short card after a reply, in the tool where they are already working.

**Someone needs warning as a budget is used up.** Email alerts go to admins with billing permissions at 50%, 75%, 95%, and 100% of a budget. For choosing the figure in the first place, the setup of a pooled group budget suggests an amount based on the group's recent usage.